A travel-itinerary builder already has discounted terms through an Amazon Bedrock private offer. Its team wants to move traffic to Claude Platform on AWS this week and settle the paperwork next month, assuming the difference will be credited later. That assumption is wrong. On Claude Platform on AWS, discounts cannot be applied retroactively to usage incurred before the private offer is accepted, so any traffic sent in the gap misses the discount. Customers who hold an existing Amazon Bedrock private offer should contact their Anthropic or AWS account representative before getting started with Claude Platform on AWS, so that discounts are applied correctly. The order for this team is to talk to the representative, accept the private offer in AWS Marketplace, and only then shift the itinerary traffic.